**Where "Unable to fetch alerts for CA." comes from**

A client of the Ruby weather server from the Model Context Protocol (MCP) tutorial may send the state `ca` and receive an error result reading "Unable to fetch alerts for CA." The code was converted to uppercase and sent to the National Weather Service at `https://api.weather.gov/alerts/active/area/CA`, and the reply was not a Hash containing `features`. That check lives in the `get_alerts` tool, which reports the failure through this helper built on the Ruby MCP SDK:

```ruby
def error_response(text)
  MCP::Tool::Response.new([{ type: "text", text: text }], error: true)
end
```